After an afternoon of guessing, the developer of a city bike-tour planner has tried three different edits to the retry code and still doesn't know why the discount for a refused Claude request won't go through.

The API can name the cause. The planner uses fallback credit, a Claude Platform beta in which a refusal's token lets the retry on another model avoid paying to cache the conversation twice. In a test request, send the token with this setting:

```text
mode: "best_effort"
```

Then read `reason` in the response. When `usage.fallback_credit.status` is `not_applied`, `reason` names the check that failed, and a corrected retry can often still redeem within 5 minutes.

That test request is billed, so it suits a deliberate test rather than a loop. The request needs the `fallback-credit-2026-07-01` beta when the token is sent as an object.